**Our old onboarding script sets `CLAUDE_CODE_ENABLE_OPUS_4_7_FAST_MODE`. Do new hires still need that line?**

Not if they run Claude Code v2.1.142 or later. The environment variable `CLAUDE_CODE_ENABLE_OPUS_4_7_FAST_MODE` was removed in v2.1.142, the release in which Claude Code's fast mode default moved from Opus 4.6 to Opus 4.7. On those versions you can delete the line from the script. Check the other places the variable might be hiding too, such as an `export` in `~/.bashrc` or `~/.zshrc`, or an entry under the `env` key of a `settings.json` file. An entry removed from a settings file stays set in a running session until the next time you launch `claude`.